PDF support has the status "always on" in both the Messages API and Managed Agents, so there is nothing to switch on before giving Claude a PDF through either one. The feature, which lets Claude work with the text, pictures, charts and tables in a PDF, is available on every Claude model. Some platforms add conditions on how the file is supplied. Amazon Bedrock, for example, takes base64 sources only, meaning the PDF is encoded inside the request.